A clinical informaticist wants to know which part of an extracted record was read from the note and which part was checked afterward. The clinical-note-extract skill in Anthropic's experimental Claude for Healthcare plugin keeps the two apart. Its workers, the tool-free subagents that each read one note, return only what they read: `value`, `span`, `unit`, `null_reason` and the three assertion axes (`presence`, `temporality` and `experiencer`). Checking happens later, in a validation pass run by the calling session. That pass executes each field's `check`, which can be a terminology lookup, a range, a date or a pattern, among others, and attaches the results to the record. A code lookup for one of her fields thus comes from the validation pass, not from the worker.